Volunteers at a community radio station upload show recordings in batches, and an agent starts a background transcript cleanup for each one. The eleventh batch never begins.

The station's session on Claude Managed Agents uses dynamic workflows (beta), where each cleanup is a workflow run: one execution of a program the agent wrote to run many agents. A session holds 10 open runs at once by default. At that point the server refuses to start another, the agent's tool call gets an error, and the client receives a `workflow_run.error` event whose `error.type` is `max_workflow_runs_error`.

Idle runs count toward the limit, so a quiet run still takes a slot. The developer can hold the batch until an open run sends `workflow_run.status_ended`, or send a `user.message` asking the agent to stop runs that are no longer needed.